# Families of authentication errors in Claude Code

Claude Code prints many messages about signing in, and the same runtime errors appear in the CLI, the Desktop app and cloud sessions because all three wrap the same Claude Code CLI. Sorting the authentication messages by what they complain about makes them easier to recognize.

The first family concerns the token or credential itself. OAuth appears by name in `OAuth token revoked`, `Failed to authenticate: OAuth token revoked`, `Failed to authenticate: OAuth session expired and could not be refreshed`, and `API Error: 401 OAuth` when `token has expired` comes after it. `API Error: 401 Invalid authentication credentials` is also an authentication error, although it does not mention OAuth.

A second family describes the login as a whole and names the next command. An expired login produces `Login expired · Please run /login`, a time-limited login produces `Login reached its time limit · Please run /login`, and a rejected login produces `Claude login not accepted · Run /login, then try again`. Each of these sends the user to `/login`.

The third family is about the browser sign-in getting back to Claude Code. It includes `The browser can't return the sign-in to Claude Code automatically`, `Couldn't start the local listener that receives the browser sign-in. Try again.` and `Failed to start OAuth callback server`. These messages talk about browsers, listeners and servers, yet Claude Code classes them as authentication errors.

Last, a message can tie one feature to one kind of login. `Artifacts need a claude.ai login` is the authentication error stating that Artifacts require a claude.ai login.